**Three assumptions that fail during a wait**

It is tempting to assume that calls run in the order they were requested, that the environment stays as it was when you were asked, and that an unanswered request blocks the outcome. None of these holds. An allowed call may start ahead of an older one that still waits, files and shell state may change, and the agent may get to the same goal differently before your answer. All three apply while a call awaits confirmation under async tools, the script-based tool calling in Claude Managed Agents (beta).